**Putting the Claude integration where the credentials already are**

In a Model Context Protocol (MCP) setup, the client often has the connections and credentials needed to reach a model like Claude already. A server that needs generated text can rely on them and leave the AI integration work to the client, asking it to make the call. MCP's name for this technique is sampling, which transfers AI integration complexity from the server to the client.